**We have far more than 20 people in our org, but my request to list users only returns 20. Is something broken?**

Nothing is broken. On the Claude API's List Users endpoint (`GET /v1/organizations/users`), the `limit` query parameter controls how many items come back per page, and its default is `20`. You can set it to any number from `1` to `1000`:

```bash
curl "https://api.anthropic.com/v1/organizations/users?limit=1000" \
    -H 'anthropic-version: 2026-10-21' \
    -H "Authorization: Bearer $ANTHROPIC_API_KEY"
```

Because `1000` is the maximum, an organization with more members than that needs multiple requests. Check the response's `has_more` field, and when it is true, pass the response's `last_id` as `after_id` to fetch the next page.